**Where Block described its use of Claude Opus 5 and Claude Fable 5**

What safeguards should do once every employee can reach frontier models, how a company applies agent orchestration patterns with Claude Fable 5, and how Fable 5 and Claude Opus 5 changed engineering work were the topics of one conversation between Anthropic and Block. Block's side came from its Head of AI Capabilities, Bradley Axen. The conversation appeared on October 8, 2026, as an Anthropic Perspectives article under the title "How Block orchestrates Claude Fable across thousands of pull requests."